Priya designs aluminum housings for a small pump maker. She has one finished model of a motor mount and wants two dozen versions with different dimensions, but she is wary of any automation that might alter the file her team already signed off.

The design-space-explore skill is built for this job. It belongs to the Claude for Manufacturing plugin in the anthropics/claude-plugins-official GitHub repository. The skill generates a batch of CAD variants directly in Autodesk Fusion by applying changed parameters to the model an engineer already has. It never designs from scratch, so Priya's mount is the starting point for every version. It also never overwrites the base model: variants are new, clearly named documents, and the skill states what was created and where. The plugin's README describes it as a reference implementation that is not actively maintained.